**Q: A colleague told me I can preview a Website Auditor report in Claude without getting an API key first. I've been burned by "free demos" before, so is that really true?**

Your colleague is right. The Claude marketplace listing for the Website Auditor plugin says that you can try it with no API key and with nothing to set up. The tool for this is `get_sample_audit`, which returns a complete sample report in the exact shape that a real audit returns. What you see is a sample, though, and not an audit of your website. Auditing your own site is a separate step that needs a Website Auditor subscription, priced at $10/month.